**Checking how much the summary shrank my prompt**

*Q: I'd like to tune my compaction trigger and see what Claude is actually left working with once older turns are summarized. Is the first usage entry the one to read?*

Read the last one. On a Claude Messages API request where threshold compaction (beta `compact-2026-01-12`) fires, `usage.iterations` lists a `compaction` iteration first and the main `message` iteration after it. The `compaction` entry reports the tokens used by the step that wrote the summary, so it is not the shrunken prompt. The final entry's token counts reflect the effective context size after compaction. If the array shows 180,000 input tokens for `compaction` and then 23,000 for `message`, the model continued from an effective context of 23,000 input tokens.